The support lead at a bicycle retailer wants agents to click one button and have a standard return-instructions paragraph appear in the email they are writing in Zoom. Her developer asks how an app can place text into the open message.

A mail plugin built with the Zoom Apps SDK, an app running in the Zoom Mail tab, does this with `insertContentToMailActiveEditor`, which inserts HTML into the active Zoom Mail composer. The Zoom Mail reference in the partner-built Zoom plugin for Claude, in Anthropic's knowledge-work-plugins repository, shows the call, with `sdk` set to `window.zoomSdk`:

```javascript
await sdk.insertContentToMailActiveEditor({
  html: '<p>This content will be inserted into the email body.</p>'
});
```

One condition applies: the HTML must comply with Tiptap HTML specifications. The developer replaces the sample sentence with the return instructions and keeps the markup within those specifications.